**We install Claude Code on our SSH hosts ourselves. What did they need for the mid-December 2026 Claude Desktop updates?**

Each of three Claude Desktop releases changed the requirement for SSH hosts:

- v19.39161.1 (December 17, 2026) needed Claude Code 2.1.352 and the SSH helper version that begins with b1ed95ffed62.
- v19.39161.4 (December 18, 2026) needed Claude Code 2.1.353, with the same SSH helper.
- v19.39161.7 (December 21, 2026) needed Claude Code 2.1.354, again with that helper.

Administrators who installed these on hosts themselves, or served them from their own mirror, had to add them before computers updated. Until they did, sessions on those hosts might not start. For v19.39161.1, both pieces had to be added, and without them updated computers might also fail to reach SSH sessions there.